To fix a single nested value, a moving company's quote assistant rebuilds an entire one-of-several-forms object in its Claude API request, copying every field across by hand. The Go function is long and breaks whenever a field is missed.

In the Anthropic Go SDK that object is a request union, a struct with an `Of`-prefixed field for each variant. Its subproperties are reachable through methods on the union struct, and each method returns a pointer to the value if it is present. The developer can test the pointer for nil and then write through it, with no rebuilding. Here `animal` is an illustrative `AnimalUnionParam` whose owner has an address:

```go
if address := animal.GetOwner().GetAddress(); address != nil {
	address.ZipCode = 94304
}
```

The same pointer serves for reading the value.